`trusted_device_id` is an optional field on two Claude Compliance API activities about additional identity checks, both returned by `GET /v1/compliance/activities`. On `step_up_authentication_succeeded` it identifies the trusted device that was used. On `step_up_authentication_failed` it identifies the trusted device that the attempt referenced. Values look like `"tdev_..."`, and the type is a string or null. The field is present only for the device key method, the one shown as `"device_key"` in the activity's `method` field.